**How to move a workload to Claude Sonnet 5.5**

Claude Sonnet 5.5 (`claude-sonnet-5-5`) launched on September 28, 2026. Two days later, on September 30, 2026, Anthropic announced the deprecation of Claude Sonnet 4.5 (`claude-sonnet-4-5-20250929`) and recommended Claude Sonnet 5.5 as the replacement. Retirement of Claude Sonnet 4.5 on the Claude API is scheduled for November 30, 2026.

1. **Confirm your platform.** Claude Sonnet 5.5 is offered on the Claude API, Claude in Amazon Bedrock, Claude Platform on AWS, Claude Models on Google Cloud (Google managed), and Claude in Microsoft Foundry.

2. **Update the model ID.** On the Claude API, replace the old ID with `claude-sonnet-5-5`.

3. **Check how you turn off thinking.** Steps 3 to 5 cover three of the five ways in which code written for Claude Sonnet 5 can break on Claude Sonnet 5.5. If a request uses the thinking type `"disabled"`, switch it to `"between_tools"`, which turns off up-front thinking on Claude Sonnet 5.5. Keep effort at `high` or below when you send it:

```json
{
  "thinking": {"type": "between_tools"}
}
```

4. **Remove forced tool use.** Forced tool use means a `tool_choice` of type `any` or `tool`. Claude Sonnet 5.5 answers either type with a 400 error, so search your request builders for both.

5. **Look for the earlier computer use tool.** Claude Sonnet 5.5 doesn't accept `computer_20251124` on the Claude API or on Claude Models on Google Cloud (Google managed). Requests on those two platforms need that tool version taken out.